**ZDR status of adaptive thinking**

Zero data retention (ZDR) is a data-handling arrangement for which adaptive thinking is eligible on Claude Platform. The eligibility has one applicable endpoint, `/v1/messages`, and it carries a qualification: restrictions apply to Covered Models. Adaptive thinking is the mode in which Claude works out for each request whether to reason and at what length, without a token budget from the caller. Eligibility of the feature does not remove the restrictions on Covered Models.